After a dispatcher at a delivery company clicks "Connect Slack", the routing app's Java server receives her token and must hand it to an agent. The app already has a vault for her, which in Claude Managed Agents (beta) is the container for MCP server credentials. The remaining step is adding a credential to it.

The Anthropic Java SDK does this with `client.beta().vaults().credentials().create`. The vault ID comes first, as a positional argument, followed by `CredentialCreateParams`:

```java
var credential = client.beta().vaults().credentials().create(vault.id(),
    CredentialCreateParams.builder()
        .displayName("Alice's Slack")
        .auth(auth)
        .build());
```

Here `displayName` labels the credential, and `auth` carries the login details. For an OAuth login to an MCP server, `auth` is a built `BetaManagedAgentsMcpOAuthCreateParams`. The returned `credential.id()` is needed later for rotating the token.